**Checking that scvi-tools can load sample data**

To see whether a new scvi-tools installation works, a simple opening check is to load a sample dataset and print its shape. Anthropic's bio-research plugin takes this approach in the installation test of its scvi-tools `environment_setup.md` (knowledge-work-plugins repository). A line beginning "Loaded test data:" followed by the value of `adata.shape` shows that loading succeeded. The function that supplies the data is `scvi.data.heart_cell_atlas_subsampled()`.

```python
adata = scvi.data.heart_cell_atlas_subsampled()
print(f"Loaded test data: {adata.shape}")
```